**I thought Claude Code's worktree path checks only applied to background sessions. Why is my interactive one being blocked?**

The worktree-isolation guard isn't limited to background work. It applies to any Claude Code session isolated in a worktree, whether interactive or background, and to worktree-isolated subagents as well. The guard checks file writes and the working directories of commands to make sure the operation doesn't reach the shared checkout. It resolves symlinks before making that check. When it can't resolve a path to one verifiable location, it blocks the operation so that nothing lands in the shared checkout, and the message names the path forms it refuses and how to retry. Symlink resolution has been part of the guard since v2.1.217.